**Q: My understanding is that the Retool plugin for Claude only works from Claude Code, since it's aimed at developers. Correct?**

No, it is not limited to Claude Code. The Retool listing in the Claude marketplace names both Claude Chat and Code: "Manage users, configure resources, and run admin operations directly from Claude Chat or Code." According to that listing, the plugin connects Claude directly to your Retool workspace. The three kinds of work it names are managing users, configuring resources and running admin operations, and it presents all three as available from either Claude Chat or Code.